Warning emails about a newsroom's fact-checking agents arrive reliably, but they contain nothing to click. The editor on duty has taped the server's address to her monitor and types it in each time.

The newsroom's self-hosted Claude Managed Agents server is missing `console.url` (environment variable `CMA_CONSOLE__URL`). This setting is the address where people open the console on your server. Risk detection alerts link to it. It has no default, and when it is unset the alerts carry no link.

On Docker Compose or Kubernetes, the developer adds it to the settings file:

```yaml
console:
  url: https://cma.example.com
```

If a `console` section is already in the file, `url` goes inside it, because the server doesn't start with two `console` sections. The address must use `https` and have no path, except that plain `http` works for `localhost` or a loopback address. He then restarts the server.